**The aquarium dispatcher was made to act and chose to hold**

A public aquarium's maintenance dispatcher must never reply with plain chat, so the developer requires Claude to call a tool on each request. The app assumes that the call will be a work order or a pump adjustment. While a slow water-chemistry test was running, the response was a call to wait, and the handler had no branch for it.

On the Claude Messages API, forcing tool use is supported with async tools, and a forced choice can pick the wait tool, which sits in `tools` beside the app's own tools. The handler needs a path for a wait call as one of the possible results. A second condition applies: forcing works only where the model and the thinking setting allow forced tool use, so the developer checks both for the configuration in use.